`/v1/skills` is where requests to Claude Platform's Skills API go. The API is distinct from the definition of an Agent Skill itself, which has three aspects: a folder structure, the `SKILL.md` format and a defined loading behavior. A developer thus learns two things, the path for calling the API and the conventions that shape a skill and determine how it loads.